Interview summaries, customer feedback exports and a review of competing apps are scattered across Tomás's folders. He is a UX researcher, and his last two reports gave advice that did not match because each drew on a different pile of material.

Research support is one of the common uses of a project in the Claude app. A project is a dedicated workspace whose uploaded files, called its knowledge base, are available to every chat inside it. Tomás can create one, find "Context" or "Files" on the right of the project's main page, and add the competitive review, the user research data and the customer feedback. Accepted file types include PDF, DOCX, CSV, TXT and HTML. With those sources centralized, Claude can help him synthesize them, draft reports and keep his recommendations consistent.